**The export link only forwards to storage**

Oren's video-review API answers export requests by redirecting to cloud storage. He put the API address into his Claude connector's download result, and every download fails.

For downloads through the experimental MCP File Uploads and Downloads extension, where breaking changes are expected, a download target's `url` must be the address that responds with the file itself. A redirect fails the download. Oren changes his MCP server's steps:

1. It checks that the user can read the file, before creating any URL.
2. It requests the file from his API without following the redirect. Following it can use up a single-use URL.
3. It takes the storage address that the `Location` header names and puts that in `url`.

That storage address has to be on an approved host. Anthropic's servers then get the file directly from storage.